**`system.message`: updating system-level guidance after a session starts**

`system.message` is a client-sent event in Claude Managed Agents, a beta feature that uses the `managed-agents-2026-04-01` beta header. It delivers privileged system-level context to an agent whose session is already underway. The context governs the turn that the event accompanies and continues to apply to every subsequent turn. The event works only on models that support it. If the agent's primary model doesn't, the API rejects the event with a validation error.